Showing the effort level, or whether thinking is turned on, in a Claude Code status line requires those values to be in the data the status line receives. Release 2.1.119 (April 23, 2026) put them there. The JSON supplied on stdin gained one field for each: `effort.level` for the effort and `thinking.enabled` for the thinking state.